# FAQ: errors, ended scripts and stalls with async tools

These answers cover Claude Managed Agents sessions with async tools (beta, header `managed-agents-2026-04-01`). The agent starts scripts, and a script can reach files, the network and credentials only by making calls.

**Why is there no event for a tool call that failed?**
Two kinds of call don't run and have no event, though the agent gets an error: a call that the agent makes outside a script, and a call by the agent or a script to a tool that the session doesn't have, such as a removed one. Failed calls to a tool of an MCP server that the API couldn't use can have events.

**Why did a small script end?**
A thread's open scripts share one memory limit, which counts scripts, their data and their open calls. Once it is passed, the server ends one or more scripts, possibly not the one responsible, closes their open calls, and the agent gets an error. Heavy memory use by other threads or sessions can lower the limit.

**Where did a stale lock come from?**
In a cloud environment, ending a script, whether by the agent or at the memory limit, ends its running command and the background processes that the command started. Cleanup can't run, so locks or partly written files can remain.

**Do async tools raise limits?**
Only the time limit for a call that becomes an MCP Task changes. Limits on script output and call results count over the script's whole life.

**Why is nothing progressing?**
The server can pause scripts while much output is unread by the agent. It can delay a call while other calls run or wait on you, or while the agent responds, lists scripts or ends one. At an organization session rate limit, the thread does nothing else until the call's later retry.